**Q: I'm assuming the tax-season-organizer skill's quarterly estimate example accounts for money already sent in this year before it gives a number. Right?**

That's right. In the worked quarterly estimate example for the tax-season-organizer skill, part of Anthropic's Small Business plugin, the user is asked this before any calculation happens: "Have you made any estimated tax payments so far this year?"

The answer matters because payments already made are subtracted from the estimated annual liability. The example's fictional sole proprietor, Sarah, replies, "I paid USD 2,000 in April for Q1." Her estimated annual liability of USD 49,097 is therefore reduced by USD 2,000, leaving USD 47,097 to be spread over the quarters that remain.